**The prompt cache and mid-session model switches in the Agent SDK**

The prompt cache is kept separately for each Claude model. This matters when a Claude Agent SDK session started with streaming input changes models through `setModel()` (TypeScript) or `set_model()` (Python). After a switch, say from `claude-sonnet-5` to `claude-opus-5`, the next request recomputes the full conversation uncached, and it does so at the new model's rates.